**Claude for Government: An Overview**

Claude for Government is Anthropic's platform for public sector agencies. It delivers Claude's coding and agentic work capabilities through a FedRAMP High authorized environment. FedRAMP is the Federal Risk and Authorization Management Program. Anthropic announced on September 30, 2026 that the platform was generally available to federal and state agencies, after a public beta that had been running since July.

Anthropic says that agencies on the platform get capabilities comparable to those of its commercial customers, without compromising compliance requirements. The company also states that new capabilities generally arrive on the commercial release cadence.

Two kinds of work are central to the platform. The first is the work of agency staff. Claude works directly with files on the desktop, and staff can use skills, plugins and projects for memo creation, reviews of RFPs (requests for proposals), casework and other tasks. The second is software work. With Claude Code, public sector teams can build and modernize the software systems that underpin public services.

The September 30, 2026 announcement also covered two products that were at an earlier stage than the platform itself. The Claude Code command-line interface and Claude for Microsoft 365 were rolling out in early access, through the same environment as Claude for Government and with the same administrative controls. An agency that wants to join either early access does so by contacting Anthropic's public sector team.